Town hall recordings at a logistics company go into one company-wide video channel, and an IT administrator is writing a job that posts the newest recording there and clears out stale ones. She needs the Zoom Video Management scopes, the OAuth permission strings tied to each endpoint, for videos inside a channel. The partner-built Zoom plugin in anthropics/knowledge-work-plugins carries a granular OAuth scopes reference in its oauth skill, and it lists:

```
List channel videos     video_mgmt:read:list_channel_videos
Add channel videos      video_mgmt:write:channel_videos
Delete channel videos   video_mgmt:delete:channel_videos
```

The reference gives each of these with an `:admin` suffix too, as in `video_mgmt:read:list_channel_videos:admin`. These strings use `channel_videos`, which differs from the `playlist_videos` scopes listed for videos in a playlist, so she checks that her job names the channel set.